**Q: Why would a month-end close bother with Ramp and Expensify when the ledger is already connected?**

Those two tools hold card spend and expense detail, which close the gap between what was actually spent and what has been coded. The month-end-prep skill in Anthropic's Small Business plugin pulls outstanding transactions and unsubmitted expenses from them and flags anything uncoded as an open item in the close packet. Its reasoning is that an owner who closes the month without seeing those items closes on a wrong number. The skill's example looks like this:

```
Open items:
  USD 4,180 in Ramp card spend, 23 transactions, not yet coded
  USD 610 in Expensify reports submitted but not approved
```